**Q: New to all this. What is Claude Marketplace actually for?**

Claude Marketplace is where teams find partner tools and services to get more from Claude. That is how Anthropic described it in a Claude changelog entry dated November 4, 2026. Its listings are agents and products from partner companies, covering areas such as security, developer infrastructure, marketing and creative work, and productivity. As of that November 2026 entry, it held over 25 partner agents and products, with Checkmarx, Netlify, Webflow, and Zoom among the newly added names. Eligible enterprise customers can also apply a portion of their committed Anthropic spend toward these solutions.